**Getting Claude's reading of a plot saved by a Python program**

After an analysis run, a program writes `plot.png` to the working directory and needs `claude-opus-5-6` to comment on it. The file has no web address, so its contents go inside the request: read as binary, base64-encoded, and converted to text. That text fills the `data` field of an image block whose `source` has type `"base64"` and `media_type` `"image/png"`.

```python
import base64
import anthropic

with open("plot.png", "rb") as f:
    image_data = base64.standard_b64encode(f.read()).decode("utf-8")

plot_block = {
    "type": "image",
    "source": {"type": "base64", "media_type": "image/png", "data": image_data},
}

response = anthropic.Anthropic().messages.create(
    model="claude-opus-5-6",
    max_tokens=16000,
    messages=[{
        "role": "user",
        "content": [plot_block, {"type": "text", "text": "What trend does this plot show?"}]
    }]
)
```